**New to Claude Cowork. How does Claude see my calendar and Slack for meeting prep? I don't want to hand over everything.**

Claude reaches your systems through connectors, and you add one for each tool you want it to use. For week-ahead meeting prep in Claude Cowork, that could mean connectors for Calendar, Slack, Gmail and Drive. The choice is per tool, and you control the permissions and access, so you decide which systems are part of the workflow. Connecting tools is worth doing because Claude is more powerful when it works directly with your systems, which for meeting prep means pulling events, threads and documents for each meeting.